A nonprofit's office manager has one small fix in mind: a few boxes on a single slide are out of line. Is that too minor for the PowerPoint help added to Claude, or is it meant only for big jobs? In the Auxi plugin from the Claude marketplace, the `auxi` skill operates PowerPoint through auxi, and its description sets no minimum size. It says: "Use this skill for any PowerPoint request, even a small one." The description names a presentation, a deck, slides or a .pptx file as things that qualify, and it lists aligning among the tasks covered. Lining up those boxes is therefore squarely within the skill's scope. The office manager should have the auxi add-in running in PowerPoint, since most tools need it.